An analyst at a sequencing core has been handed a file with no notes and cannot tell whether its expression values are original read tallies or numbers that someone has already transformed. This matters because scvi-tools needs integer counts. The data preparation reference in the scvi-tools skill of Anthropic's Bio-Research plugin starts by loading the file with scanpy and inspecting `adata.X`, the main matrix of the AnnData object. It prints the shape, the dtype, the minimum and the maximum, and it tests for integers by comparing the stored values with their integer-cast versions using `np.allclose`.

```python
import scanpy as sc
import numpy as np

adata = sc.read_h5ad("data.h5ad")

print(f"Shape: {adata.shape}")
print(f"X dtype: {adata.X.dtype}")
print(f"X contains integers: {np.allclose(adata.X.data, adata.X.data.astype(int))}")
print(f"X min: {adata.X.min()}, max: {adata.X.max()}")
```